**Family price and stock in Claude Commerce Agents**

A family, in Anthropic's commerce-agents repository, is a product record that has options such as size, and each variant beneath it carries its own id, price and stock. According to `docs/backends.md`, the family's storefront price is the price of its lowest in-stock variant, shown as a "from" price, and the family counts as in stock while any variant is. The merchant portal works differently: its price is the lowest variant's whether or not that variant is in stock, its stock is the sum across variants, and it reads the per-variant range from the pricing context.